**Untrusted case text in Claude app evals**

Untrusted case text is any eval input sourced from transcripts, tickets or logs. It should not be interpolated into a hand-written, ad-hoc HTML page for review, because a `<script>` inside a support ticket could then run in the reviewer's browser. Two safe presentations exist. Markdown is one. The other, available when the cases are already in the eval's results row shape, is the eval report builder used by `/claude-api build-eval`, whose `report.html` escapes, sanitizes and sandboxes case text.